Drone-inspection reports for a roofing contractor are produced by a Go service that already imports `github.com/aws/aws-sdk-go-v2/aws`. The developer now has to add Claude Platform on AWS to the same file, point it at the contractor's workspace, and avoid two packages fighting over one name.

The Anthropic Go SDK supports Claude Platform on AWS in beta. Its package path also ends in `aws`, so the import takes the alias `anthropicaws`, which prevents a collision when both packages are imported:

```go
import (
	anthropicaws "github.com/anthropics/anthropic-sdk-go/v2/aws"
	"github.com/aws/aws-sdk-go-v2/aws"
)
```

To construct the client, the code calls `anthropicaws.NewClient(ctx, cfg)`, where `ctx` is a context and `cfg` is an `anthropicaws.ClientConfig` value. The workspace can be given in either of two ways: by setting `WorkspaceID` on that config, or by setting the `ANTHROPIC_AWS_WORKSPACE_ID` environment variable where the service runs.